The API settings page in claude.ai (**API** under **Organization settings**, at `claude.ai/admin-settings/api-access`) is where a Claude Enterprise organization creates a Compliance Access Key, the scoped credential for the Compliance API. The organization's primary owner or an organization owner signs in, finds the **Keys** section, and clicks **Create key**. They then name the key, select one or more scopes, and click **Create**. The Compliance API must be enabled first.